Because the files live on the computer or server that hosts the app rather than in a Claude account, Anthropic has no way to transfer them into Claude automatically. Losing access to the app does not erase them, though. Anthropic explained both points on December 15, 2026, about work created in the standalone Claude Science app.